**Q: The feed says a member's Smart Reports access was revoked, but none of our admins remember doing it. What else could cause that?**

The member may have left the organization. Claude's Compliance API records `claude_insights_resource_access_updated` in `GET /v1/compliance/activities` when a member's delegated scope changes. That scope is the set of directory groups, or the values of one directory attribute, that the member may run Smart Reports on. Smart Reports are aggregate analyses of organization usage.

The activity has two possible origins. An organization admin can set or revoke the scope, or Smart Reports itself can revoke it when the member leaves the organization, in which case the actor is a system actor. Check the event's `actor` to see which one applies.